**How do I configure `ant` for Claude Models on Google Cloud (Anthropic managed)? Do I log in first?**

Skip the login, because `ant auth login` doesn't apply to that platform. The `ant` CLI takes two values, a Google Cloud project and a workspace ID. Supply them as environment variables:

```sh
export ANTHROPIC_GOOGLE_CLOUD_PROJECT="<project>"
export ANTHROPIC_GOOGLE_CLOUD_WORKSPACE_ID="<workspace-id>"
```

The equivalent flags are `--google-cloud-project` and `--google-cloud-workspace-id`.

Other credentials can outrank these settings. `ant` uses the first match in its order, and `ANTHROPIC_API_KEY`, `ANTHROPIC_AUTH_TOKEN`, a profile named by `--profile` or `ANTHROPIC_PROFILE`, and Workload Identity Federation variables all come before Google Cloud. Run `ant auth status` to see which source won.